**`systemPrompt` with a custom string**

`systemPrompt` in the TypeScript Claude Agent SDK, or `system_prompt` in the Python SDK, accepts a custom string. That string replaces the default system prompt entirely with your own instructions, and the SDK sends only what you provide. In Python the form is `ClaudeAgentOptions(system_prompt=custom_prompt)`; a very large string there can exceed the OS argument-length limit. In TypeScript it looks like this:

```typescript
import { query } from "@anthropic-ai/claude-agent-sdk";

const customPrompt = "You are a Python coding specialist.";

for await (const message of query({
  prompt: "Create a data processing pipeline",
  options: {
    systemPrompt: customPrompt
  }
})) {
  // ...
}
```